**Checking what Claude can use in a Slack channel (Claude Tag)**

To find out which connectors, plugins, skills, and repositories reach a given Slack channel in Claude Tag, and where each one originates, open the channel's page from the **Channels** tab at `claude.ai/admin-settings/claude-tag`. Inherited items show up there together with the channel's own. Items that arrive through a bundle from the **Bundles** tab are grouped under that bundle's row. The origin of a bundle, or of an item that isn't in one, is given in the **Inheritance** column. This listing is the **Claude's access** table, and workspace pages and the **Slack** page have one too.